**Q: Our bot can't get into a session with the Zoom Video SDK for Linux, and we're seeing codes in the 3000s. How do we tell a missing password from a bad one?**

They have separate codes. The Zoom plugin's Video SDK Linux guide lists three session errors:

- 3001, Session_Join_Failed: the app failed to join.
- 3008, Session_Need_Password: a password is required.
- 3009, Session_Password_Wrong: the password is wrong.

A 3008 tells you that the session requires a password, whereas a 3009 tells you that the password supplied was incorrect. The guide describes 3001 only as a failure to join, without naming a cause.